The plan for a chat bot at a warehouse robotics company looked simple: a security lead types "approve" in a channel, and the bot records the sign-off on the matching Claude security item. The developer searched for a write call and found none.

Such sign-offs are Security posture attestations, recorded statements by a person about how the organization stands on a recommended control. The Compliance API reads attestations and cannot make them. They are made only on the Security posture page in claude.ai **Organization settings**, by someone who can attest.

A workable bot splits the job. It reminds the lead to open **Security posture** and attest there. It then watches the Compliance API Activity Feed, using the `read:compliance_activities` or `read:org_audit` scope, for the activity that is recorded when someone attests to a control.